Suppose a client posts a request whose `Mcp-Name` header carries `foo` but whose JSON-RPC body carries `bar`. A Model Context Protocol (MCP) server on Streamable HTTP revision 2026-07-28 rejects it with status `400 Bad Request`, and the response body can look like this:

```json
{"jsonrpc": "2.0", "id": 1, "error": {"code": -32020, "message": "Header mismatch: Mcp-Name header value 'foo' does not match body value 'bar'"}}
```

Here the message names the conflicting header and both values. The code `-32020` identifies the error as `HeaderMismatch`.